# Worked example: letting Claude Code read the history of `main`

A developer wants Claude Code to run `git log` commands against the `main` branch without a permission prompt. A `*` in a Bash rule matches any text, including spaces, and can appear anywhere in the rule, so several allow rules look plausible.

**Attempt 1: `Bash(git log main)`.** With no `*`, the rule matches one exact command, in the way that `Bash(npm run build)` covers `npm run build` and not `npm run build --watch`. Adding an option takes the command outside the rule.

**Attempt 2: `Bash(git * main)`.** This is far too wide. The `*` stands in for the subcommand and for options placed before it, so `git merge main` and `git push origin main` match. So does `git -c core.fsmonitor=<script> diff main`, where `-c` has git run a named program. Plain `git log` doesn't match, and Claude Code warns about this allow rule at startup.

**Attempt 3: `Bash(git log * main)`.** The subcommand is now fixed:

| Command | Result |
| :- | :- |
| `git log --oneline main` | matches |
| `git log -5 main` | matches |
| `git log --output=<file> main` | matches |
| `git log main` | no match |
| `git push origin main` | no match |

The developer can keep attempt 1 alongside this rule to cover `git log main`.

**Alternative: `Bash(git log *)`.** If any `git log` command is acceptable, this single rule works. It also matches bare `git log`, because a final `*` after a space includes the command alone. That behavior needs the `*` to be the only wildcard; `Bash(* --help *)` matches `npm --help x` but not `npm --help`.